From inside the container that relays Claude's tool calls, a developer at a 3D-printing bureau finds she can connect to nearly anything on the network. The print-queue tool server has also grown delete and export functions that the assistant never uses.

Both findings are least-privilege gaps in an MCP tunnel deployment on Claude Platform (research preview), and each has its own fix.

**Network reach.** The proxy and cloudflared should be able to reach only the destinations listed in the tunnel's network requirements. On Kubernetes, NetworkPolicy enforces this. On Docker Compose, host firewall rules do.

**Server scope.** Each MCP server should expose only the tools and data required for its purpose. The print-queue server keeps what the queue assistant needs and drops the delete and export tools.